"Can a model be its own second opinion?" asks an engineer building a greenhouse climate-planning agent. The agent runs on Claude Fable 5.2, and she assumed the model it consults would have to be a different one. Her company hasn't applied to any of Anthropic's verification programs.

With the advisor tool, one model ID can fill both seats. The executor, which carries out the task, is `claude-fable-5-2`, and the advisor's `model` can be `claude-fable-5-2` as well. A Claude Fable 5.2 executor has just one other permitted advisor, `claude-mythos-5-2`.

That second option has the same capabilities and prices as Claude Fable 5.2, but Claude Mythos 5.2 is available only to verified organizations, such as those in the Cyber Verification Program. For her greenhouse agent, the workable pairing is `claude-fable-5-2` in both roles.